A newsroom tool suggests headlines using Claude Fable 5.2 at `medium` effort. Editors want faster suggestions, so the developer added a line telling the model to answer right away without deliberating. Responses still begin with reasoning, and he is now trying stronger wordings of the same line.

Rewording the prompt is the wrong lever for this model. When Anthropic tested an instruction to answer directly with no deliberation, Claude Fable 5.2 kept thinking at `medium` effort and above. The headline tool sits right in that range.

The recommended control on Claude Fable 5.2 is effort, the Claude API parameter that guides thinking depth. The developer should lower the `effort` level in place of adding a think-less prompt. Effort doesn't guarantee a token count, so if he also needs a firm ceiling on output, `max_tokens` provides it.